`{"type": "self_hosted"}` is the complete `config` value for a Claude Managed Agents environment whose tools execute on your infrastructure. It has no sub-fields for pools, capacity or networking, since you control those on your side. In the Anthropic Python SDK, the call sits under the `beta` namespace:

```python
import anthropic

client = anthropic.Anthropic()

environment = client.beta.environments.create(
    name="self-hosted", config={"type": "self_hosted"}
)
```